Hermoso affiliate programs pay commission on sales, according to the listing for the Hermoso Creators & Affiliates plugin in the Claude marketplace. Applications are open to anyone through a public page. Once an applicant is approved as an affiliate, the listing says, that person receives two things: a code and a tracked link.